**First time wiring up the Claude API, and the tutorial I'm following targets Claude Opus 4.5. What goes in the model name slot?**

Either of two values selects Claude Opus 4.5 on the Claude API. The full model ID is `claude-opus-4-5-20251101`, and the shorter alias is `claude-opus-4-5`. A request can name whichever one you prefer.

Before you build much on that tutorial, know that Claude Opus 4.5 is deprecated. It still functions, but it is no longer recommended, and its retirement date is January 22, 2027. For new work, the recommended replacement is Claude Opus 5.6, the current Opus model.